# Five moments to stop and call your Anthropic account team

Offering zero data retention (ZDR) to eligible end customers of your Claude-based product means separating their traffic from everyone else's. Several steps need Anthropic's involvement.

**1. You want to keep an existing Google Cloud project off ZDR.** On Claude Models on Google Cloud (Google managed), you can skip creating a new project by asking the team to exclude a linked one that your non-ZDR requests use. Ask before accepting the Platform Zero Data Retention terms, and accept only after they confirm. That whole project then has to meet its models' 30-day retention requirement.

**2. You signed ZDR terms outside the Verification Portal.** Ask before routing traffic through a new workspace. Separately, new workspaces copy no settings, so inspect spend limits, rate limits and, for US-only inference, data residency.

**3. PHI meets 30-day retention.** An organization admin enables 30-day retention for the ineligible group's workspace. If your Business Associate Agreement covers protected health information (PHI) only with ZDR, PHI can't go there. Using PHI with a model that requires 30-day retention means asking about a separate HIPAA-ready organization and waiting until it's confirmed ready.

**4. The eligible workspace shows standard retention.** On the workspace-based platforms (the Claude API, Claude Platform on AWS, and Anthropic-managed Google Cloud), an organization admin checks each workspace at platform.claude.com/data-controls/retention. The ineligible group's workspace should have 30-day retention, and the eligible group's shouldn't. No error reveals a mistake.

**5. The access test keeps failing.** A request to a covered model through the eligible workspace returns `404` or the model-specific data retention `400` until access is on. Escalate if it continues, and never enable 30-day retention there as a workaround.